**Turn ended, deploy check finished later. What goes in the next request?**

*Async tools, Claude Messages API. No pending `tool_use` to respond to.*

Since Claude ended its turn, there is no wait call to answer. Hold off until one of the running calls has a result, then send a `user` message carrying it under the original call's ID:

```json
{
  "role": "user",
  "content": [
    {
      "type": "tool_result",
      "tool_use_id": "toolu_03",
      "content": "Job 5 finished. All checks passed."
    }
  ]
}
```

The late result can be the whole message unless Claude's last response was empty. Claude may then call tools or end the turn again, so keep looping while calls are running. Although the role is `user`, your application produced this message: never count it as the user's approval of a risky call.